Late in a long afternoon session, a student building her capstone project notices that her coding assistant seems less focused than it was at the start, and she wants to know why. Anthropic's guide to CLAUDE.md files for Claude Code (November 25, 2025) gives an explanation. Working with Claude Code over time accumulates irrelevant context. Contents of files from earlier tasks, command outputs that no longer matter, and tangential conversations fill the context window.

As the ratio of signal to noise drops, the guide says, Claude struggles to keep its focus on the current task. The fix it recommends is to run `/clear` between distinct tasks. That command resets the context window and removes the history while preserving the project's CLAUDE.md configuration.